**Evaluating a plugin means trusting it**

Scoring a Claude Code plugin involves running it. Its skills, hooks, and agents get loaded, and its suite of test cases executes locally on your computer, acting as you. Before testing an unfamiliar plugin, ask whether you would load it with `claude --plugin-dir`, because the decision is identical. If you don't trust the plugin, leave it unevaluated. The command that carries this responsibility is `claude plugin eval`, available from Claude Code v2.1.269.